Some network configurations block the browser redirect that Claude Code's guided setup uses to create a GitHub App on a self-hosted GitHub Enterprise Server (GHES) instance. An organization in that situation can still connect its instance by building the GitHub App itself on GHES, with the permissions and events that Claude Code requires, and then entering the app's details in Claude. To reach that path, click **Connect** or **Add instance** and skip **Set up automatically**. The option to select is **Add manually**. The feature requires a Team or Enterprise plan.